Jonas administers the repositories for three teams, and each has asked him to set up credentials so its MCP server can be published automatically. He doesn't know what to store for whom. For GitHub Actions publishing to the MCP Registry, which is in preview, the answer follows from the authentication method in each team's workflow.

The team using GitHub OIDC, the recommended method, runs `./mcp-publisher login github-oidc` and needs no dedicated registry secret at all. The team using a GitHub Personal Access Token (PAT) needs a secret named `MCP_GITHUB_TOKEN` containing that token; for an organization token, it should be an Environment secret on the `mcp-registry-publish` environment. The team using DNS authentication needs a secret named `MCP_PRIVATE_KEY` containing its Ed25519 private key. Package registry credentials are a separate matter: a workflow that publishes to npm also needs `NPM_TOKEN`.